"Enterprise applications" is the name of an area in the Microsoft Entra admin center, and it is Microsoft's term for any app that an organization integrates. The name has no connection to Claude's Enterprise plan or to any other Claude plan type. Team plans, Enterprise plans, and Console organizations all add Claude there when setting up single sign-on (SSO) with Microsoft Entra ID.